A verification standard in a Managed Agents agent's prompt covers only what is written into it. On one of the authors' runs of the Claude Cookbook orchestrator-pattern notebook, both the team and the solo frontier agent verified all twenty facts against nps.gov, yet both built their list of parks from model memory. Kings Canyon, #12 by area, ended up in the #10 slot that belongs to Great Smoky Mountains. When the premise or the question decomposition matters, spend one more delegation on having a worker verify it.